Will this request fit? In a multi-turn conversation with Claude, each turn's input holds the previous history plus the current user message, so the total keeps growing toward the context window limit, which is up to 1M tokens depending on the model. You can get an estimate of token usage before the messages go to Claude and compare it with your model's window. The Claude Platform feature for that estimate is the token counting API.